The Data Processing Addendum, abbreviated DPA, is a document from Anthropic that can be viewed and signed. Instructions for both actions are in the Claude Help Center at support.claude.com. The relevant article is titled "How do I view and sign your Data Processing Addendum (DPA)?", and it is one of the 23 articles in the "Privacy and legal" collection.